**I'm writing error handling for Claude's code execution tool and I'd love to cover the shared cases once. Which error codes can come from either the shell side or the file-editing side?**

Four codes are common to both sub-tools of the Claude API's code execution tool, `bash_code_execution` and `text_editor_code_execution`. You read them from the `error_code` field in the tool result's `content`.

| Code | Meaning |
| --- | --- |
| `unavailable` | The tool can't be used for the moment; the condition is temporary. |
| `execution_time_exceeded` | The call ran longer than the maximum execution time. |
| `invalid_tool_input` | The tool received invalid parameters. |
| `too_many_requests` | The rate limit for tool usage was exceeded. |

One shared handler can cover these four. Each sub-tool also has a code of its own: `output_file_too_large` for bash and `file_not_found` for the text editor.